`perf_fields`, when missing from a hillclimb/v2 `state.json`, leaves the renderer to use its default runtime columns: `cost_usd`, `in_tokens`, `out_tokens`, `web_searches`, `tool_calls` and `latency_s`. To get different columns, write the array into `.claude/hillclimb/<flow>/_state.json`. The built-in adapter, which reads the run directory and produces `state.json`, passes `perf_fields` through from that file, and does the same for `metrics`. A custom adapter is not required.

```json
{ "perf_fields": [{ "id": "in_tokens" }, { "id": "latency_s" }] }
```